The pia-generation skill in Anthropic's privacy-legal plugin (claude-for-legal repository) gives three examples of bad risks in a Privacy Impact Assessment. "Data breach" applies to everything and says nothing; a better entry describes support staff reaching location history through the admin panel without audit logging. "Non-compliance with GDPR" is circular, because the assessment is supposed to assess compliance; the fix is to name the specific article and the gap. "Users might not like it" is vague; a better version says users who opted out of marketing may still receive it because the opt-out flag isn't checked.